**Q: Can I use ClaudeForFoundationModels on an OS older than 27? And is it stable yet?**

No on both counts. The Swift package `ClaudeForFoundationModels` is in beta. It targets the server-side language model API that Apple's Foundation Models framework introduced in the OS 27 betas, and its APIs may change before general availability.

You need three things:

- iOS 27, macOS 27, visionOS 27 or watchOS 27 (beta), the releases whose Foundation Models framework supports server-side language models.
- Xcode 27 (beta).
- A credential, either an App Attest client ID from the Anthropic console or an API key for simulator development.